While reviewing a colleague's pull request, Tomás sees a callback that returns bare HTML labeled as plain `text/html`. The colleague wants that markup to show up as an interactive panel in a Claude conversation, and Tomás wants to know what the returned object should hold.

The panel is an MCP App, UI served by an MCP server. In the JavaScript MCP Apps SDK, the `registerAppResource` callback returns a `contents` array whose entries carry four fields. `uri` is the resource's `ui://` URI. `mimeType` must be `text/html;profile=mcp-app`, which the SDK exports as `RESOURCE_MIME_TYPE`. `text` is the HTML string to render. `_meta` holds UI metadata such as `csp`, the setting that lists outside origins the sandbox may load scripts from.

```js
contents: [{
  uri: 'ui://quickstart/dice',
  mimeType: RESOURCE_MIME_TYPE, // text/html;profile=mcp-app
  text: DICE_HTML,              // the HTML string
  _meta: { ui: { csp: { resourceDomains: ['https://unpkg.com'] } } },
}]
```